A platform administrator at a publishing company locked down Claude Code so that only company-approved code runs inside it. Then a plugin that she had switched on for all members through claude.ai stopped running its code, and she assumed something was broken.

This is how the `allowManagedModsOnly` option in Claude Code managed settings works. A mod is a plugin that runs code inside Claude Code. With the option set, the built-in guard doesn't check a mod that counts as the organization's, so that mod still runs. Any other mod is treated as a user's and refused, and a mod that the organization turns on for its members on claude.ai falls in that refused group. She should also check that at least one mod counts as the organization's: when none does, no installed mod runs its hooks at all.